A missing **Can view** or **Can manage** option, when editing a custom role in claude.ai, means that the **Security posture** row is absent from the **Admin permissions** tab. Without the row, nobody gets view-only or attest-without-ownership access of that kind, and the Security posture page opens only to an **Owner**, a **Primary owner**, or someone whose custom role has **Owner access**. One case where the row is unavailable is an organization on a HIPAA-ready Enterprise plan.